Not every turn in a conversation calls for reasoning, and thinking tokens spent on turns that don't need them are wasted. Claude Opus 4.8, launched May 28, 2026, addressed this by reasoning only on the turns that required it, which cut such waste compared with Claude Opus 4.7 running at an equal effort level. The feature that had to be enabled for Claude Opus 4.8 to behave this way is adaptive thinking.